Building project-level assets in Dataiku is something an agent can do by driving Dataiku Cobuild. The plugin that gives an agent this ability is Dataiku Headless, which Dataiku made and which is listed in the Claude plugin marketplace. Cobuild handles the building side, next to the typed MCP (Model Context Protocol) tools that the same plugin offers for inspection.